**What inputs does Remove Federation Rule Workspace take?**

This Claude API endpoint, which disables a workload identity federation rule for a workspace, takes two path parameters, both strings:

- `federation_rule_id`: the ID of the federation rule.
- `workspace_id`: the ID of the workspace to disable the rule for.

They fill the placeholders in `DELETE /v1/organizations/federation_rules/{federation_rule_id}/workspaces/{workspace_id}`, with the rule ID first and the workspace ID last. The endpoint also accepts an `anthropic-version` header, which is an optional string; a request might send `anthropic-version: 2026-10-21`. Separately from these inputs, the call must be authenticated with an OAuth access token that has the `org:admin` scope, and an Admin API key is not accepted.